**Analytics recipe: counting tool calls by cause (Python)**

A weekly report on Claude Managed Agents (beta) sessions is misleading if it totals every `"deny"` as a blocked threat. Tool-use events carry the outcome in `evaluated_permission` and usually an `evaluation` object naming the policy. This function sorts events, parsed from JSON into dictionaries, into buckets.

```python
def bucket(event):
    outcome = event.get("evaluated_permission")
    evaluation = event.get("evaluation")
    if evaluation is None:
        return {
            "deny": "tool not enabled",
            "allow": "always_allow (older event)",
            "ask": "always_ask (older event)",
        }.get(outcome, "unknown")
    if evaluation["type"] != "auto":
        return evaluation["type"]
    reason = evaluation["evaluated_permission"].get("reason_code")
    return f"auto/{outcome}/{reason}"
```

**Missing `evaluation`.** A `"deny"` without it appears when the agent named a tool that is not enabled in the session, which the server refuses without evaluating any policy. Events recorded before the field was introduced also lack it, and for those `"allow"` reads as `always_allow` and `"ask"` reads as `always_ask`.

**The two `indeterminate` buckets.** Under `auto`, the policy in which the server evaluates each call, `auto/ask/indeterminate` counts calls that paused for your approval because the server reached no determination. `auto/deny/indeterminate` counts calls denied without a determination, which happens in situations such as the organization being out of credits or at a spend limit. Only `auto/deny/high_risk` reflects a judgment that the call was high-risk.

**One tool in several buckets.** This is expected under `auto`. The server considers context such as the tool, the input, the agent's earlier calls, and what you asked for, so two calls to the same tool can end differently. A call determined safe is allowed as under `always_allow`, and a call with no determination waits as under `always_ask`.